A member of a seat-based Claude Enterprise plan who has run out of included usage can ask organization Admins for more with one click. The request covers two possible outcomes: usage credits enabled for the member's account, or an upgrade to a Premium seat for someone assigned a Standard seat. "Request sent to admin" confirms the submission. The link that starts it, shown upon reaching the limit, reads "Request usage credits".